**Q: If I'm talking to Claude out loud and need to paste in a link, do I have to start a new chat and explain everything again?**

No. A single Claude conversation can move between typing and voice mode, and the earlier context comes along each time, so nothing is lost at the switch.

That covers your case: drop into text to enter something exact, like a URL or a snippet of code, then return to speaking. It works in the other direction as well. You might begin by typing at your desk and then carry on hands-free in voice mode when you get up.